**Q: I keep reading that a side effect can be "unexpected" even when something close to it is already on the label, and honestly I can't picture it. Does the anthropics/healthcare clinical trial protocol template give any examples?**

It gives two. In the template shipped with the clinical-trial-protocol skill in Anthropic's anthropics/healthcare repository, hepatic necrosis would be unexpected by virtue of greater severity if the Investigator's Brochure (IB) or package insert referred only to elevated hepatic enzymes or hepatitis. Cerebral thromboembolism and cerebral vasculitis would be unexpected by virtue of greater specificity if the IB or package insert listed only cerebral vascular accidents. In each case a related condition is listed, but not at the severity or specificity actually observed.